**Choosing between `client.Messages` and `client.Beta.Messages` in the Claude C# SDK**

The Anthropic C# SDK has two paths to the Messages API. Non-beta features go through `client.Messages.*` with types from `Anthropic.Models.Messages`. Beta features go through `client.Beta.Messages.*` with types from `Anthropic.Models.Beta.Messages`. Each namespace defines its own `MessageCreateParams`, so decide on the path before writing the request.

*Are you sending images, asking for citations, or passing search results?* Stay on `client.Messages.*`. Vision, citations and search results are non-beta. Mid-conversation system messages and request and response headers are non-beta as well.

*Do you need the memory tool?* It also belongs on the non-beta path, wrapped in a `ToolUnion`:

```csharp
Tools = [new ToolUnion(new MemoryTool20250818())]
```

*Are you working with user profiles?* No beta path is involved. Create one with `client.UserProfiles.Create(...)`, fetch one with `.Retrieve(id)`, and enumerate them with `.List()`. The id returned for a profile goes into the `UserProfileID` property of `MessageCreateParams`.

*Does the request include the advisor tool?* Switch to `client.Beta.Messages.*`. The advisor tool is beta, and its type is `BetaAdvisorTool20260301`.

*Are you setting a task budget?* That is beta too. The budget lives on a `BetaOutputConfig`, assigned as `TaskBudget = new BetaTokenTaskBudget { ... }`, and the request is sent with `client.Beta.Messages.*`.

Among these features the type names reflect the split. `BetaAdvisorTool20260301`, `BetaOutputConfig` and `BetaTokenTaskBudget` carry the `Beta` prefix, and `MemoryTool20250818` does not.